# Compliance review cases and how a response closes them

A compliance review case is a record of an organization's messages that Anthropic flagged and sent to that organization to review. The Claude API represents it as a `BetaComplianceReviewCase` object. The case lists the flagged messages by ID and does not carry their content.

An organization reports its conclusion through Respond to Review Case, one of the Claude API's beta endpoints:

```
POST /v1/compliance/review/cases/{case_id}/respond
```

The `case_id` path parameter is a string holding the case's ID, which has the form `rvc_...`. An Admin API key with the `write:compliance_review_cases` scope can call the endpoint.

The conclusion on the whole case goes in the `determination` body parameter, which takes one of two values. `"violation"` says that the messages violated a policy, and `"no_violation"` says that they violated none. A request may also carry `verdicts`, which are conclusions on individual messages, but Anthropic doesn't check the overall `determination` against them.

Responding is final. The response closes the case, and a closed case can't be reopened, so the review should be finished before the request goes out.

On success the endpoint returns the `BetaComplianceReviewCase` object. An example 200 response has these fields:

- `id`, `organization_id` and `workspace_id`
- `created_at` and `updated_at`
- `enforcement_action` and `enforcement_actions`
- `policy_categories`
- `status`
- `transcripts`, whose entries each have an `item_id` and a `user_profile_id`
- `type`, with the value `"compliance_review_case"`